**Q: Isn't the MCP Filesystems working group the one handling file uploads and file pickers?**

No, those belong to a separate group called File Uploads. The Filesystems working group of the Model Context Protocol (MCP) has a different job: aligning MCP Resources with general filesystem semantics. It has three leads, Sambhav Kothari, Ola Hungerford, and Daniel Temesgen, and its Discord channel is `#filesystems-wg`. If your question is about how Resources relate to the way filesystems generally behave, Filesystems is the right group. If it is about declaring file inputs so that a host can show a native picker, go to File Uploads in `#file-uploads-wg`.